Suppose a draft is not ready for colleagues yet, or you have a question that you would prefer to keep out of a team channel. Claude Tag gives you a private spot for both: open a direct message (DM) with Claude. Nothing you do in that conversation reaches the team's channels, which makes the DM the simplest setting for experimenting first and sharing later.